The board of a land trust wants to know whether the gala is worth repeating, and the events manager has only scattered memories of earlier years. He needs dates, venues and totals side by side. The Blackbaud connector in Claude can search fundraising events in Raiser's Edge NXT by name or keyword and retrieve details such as dates, locations and funds raised. His request can be as direct as this:

"Find any events titled 'Annual Gala' and show details including attendance and funds raised."

If he is unsure of the exact title, a keyword also works as the search term. Event research of this kind suits planning future events, comparing how events performed and researching past activities, which is what the board's question calls for.